**My driver class implements `file_upload` and `javascript_exec`, so aren't they available automatically?**

*Node project, Anthropic TypeScript SDK.*

Implementing them is only half of it. Both members of Claude's beta browser toolset stay off until `configs` enables them, and enabling them calls for a `confirm` callable:

```typescript
const browser = new MyBrowser(backend, {
  configs: { javascript_exec: { enabled: true }, file_upload: { enabled: true } },
  confirm: makeConfirm(),
  urlPolicy
});
```

Here `MyBrowser` is that driver class, `makeConfirm()` is your factory for the approval callable, and `urlPolicy` is your check on `navigate` URLs.

Add a `filePolicy` before expecting uploads to work, because without one the SDK refuses any upload that gives a path or document ID. Leave `javascript_exec` out unless egress rules already restrict the browser's outbound connections to the hosts the task requires.